A laundromat chain's chat assistant already runs on Sonnet and Haiku models. Its developer now wants Claude to update prices in a desktop machine-management program and asks whether those families can do it.

They can, through the computer use tool on Claude Platform, which lets Claude take screenshots and control the mouse and keyboard. Six Sonnet and Haiku models support computer use in some tool version:

- Sonnet: `claude-sonnet-5-6`, `claude-sonnet-5-5`, `claude-sonnet-5`, `claude-sonnet-4-6`
- Haiku: `claude-haiku-5-5`, `claude-haiku-4-5-20251001`

Being on this list doesn't mean that a model accepts every version of the tool. Claude Sonnet 4.6 supports computer use only through `computer_20251124`, which requires a beta header, and not through the `computer_toolset_20260801` toolset. Some other models accept only the toolset and return a 400 error for earlier versions. The developer should confirm the version for the chosen model before writing the request.